**Q: I'm writing an inventory of the Claude API routes our service calls, with the data handling status of each. Which paths fall under the Managed Agents status?**

Three endpoints fall under it:

- `/v1/agents`
- `/v1/sessions`
- `/v1/environments`

All three carry the data handling status of Claude Managed Agents, which is in beta. For zero data retention (ZDR), the status is not eligible, except for self-hosted Managed Agents under Legacy ZDR. For HIPAA, the status is not eligible, across all Managed Agents sub-features. So the entry for `/v1/environments`, where you manage sandbox configurations, reads the same as the entries for `/v1/agents` and `/v1/sessions`. For sessions, you can also record that they are stateful and that transcripts persist until you delete them.